A contractor building a homeowners' association portal has spent hours regenerating credentials. Residents can join open meetings from the browser, but the passcode-protected board meeting rejects them in a way that looks like a login problem.

The cause may be one letter. In the Zoom Meeting SDK Web Client View, the key that carries the passcode in `ZoomMtg.join` is `passWord`, with a capital W. The Meeting SDK Signature Playbook in the Zoom plugin for Claude flags this as a web-specific gotcha: if the meeting has a passcode and that key is missing or misnamed, the join fails in a way that looks like auth trouble. The contractor should open the `ZoomMtg.join` call, confirm that the passcode is being passed, and confirm that its key is spelled exactly `passWord` and not with a lowercase w.